# Annotated session log: twelve lines after a user presses Stop

An inventory app on Claude Managed Agents (beta) has one workflow run open, meaning the server is executing an agent-written program across many agent threads. The log below comes from its Python SDK client.

**1. The client sends `user.interrupt` without `session_thread_id`.** Passing the primary thread's ID has the same effect. The agent's turn stops, and no run ends. The run might pause or continue, and the events might not reveal which.

**2. An earlier `agent.custom_tool_use` is still unanswered.** It arrived on the primary stream, with `session_thread_id` naming a run thread. It should have been answered on arrival, because the session can stay `running` while other threads work. The interrupt left it waiting.

**3. The session goes `idle` with `requires_action`, and a `user.message` returns 400.** Waiting calls come first. A session with async tools can accept the message here.

**4. The client cancels the allowed custom call**, passing the event's `id` as `custom_tool_use_id`:

```python
client.beta.sessions.events.send(
    session_id,
    events=[
        {
            "type": "user.custom_tool_result",
            "custom_tool_use_id": event.id,
            "is_error": True,
            "content": [{"type": "text", "text": "The user stopped the stock count."}],
        },
    ],
)
```

A call that asked for confirmation would be canceled differently: send `user.tool_confirmation` with the `id` as `tool_use_id` and `result` set to `deny`.

**5. A second `user.message` asks the agent to stop its runs.** The same event type could have asked it to continue them, and runs might wait for such a message after an interrupt. Had the idle reason been `budget_reached`, the budget would need raising or removing first.

**6. `workflow_run.status_ended` arrives** with `result` `{"type": "stopped"}`.